**Getting structured data out of an image with Claude**

A developer who has a picture of a nutrition label and wants its calories, fat, cholesterol, carbohydrates and protein as named fields can get them from the Claude API by pairing image input with a custom tool. The image goes into the user message, and the tool describes which fields to fill. This pairing of vision and tool use suits images like nutrition labels, where values need to end up as structured data. Anthropic's Claude Cookbook demonstrates it in Python with `claude-opus-5-5`, in a recipe published May 15, 2024, titled "Using vision with tools".